**Prompt review: a first draft for an internal Q&A agent in Claude Cowork**

A platform engineer submitted this prompt for an "Ask the Company" agent, which answers engineers' questions from the company wiki, code and warehouse in Claude Cowork:

```text
Build an internal "ask anything" agent for engineers. Find the answer across our systems.
```

**Comment 1: there are no example questions.** Add one per question type. "How do I get a staging API key" is a how-to, "what owns the orders table" is an ownership lookup, and "why did deploys slow down last month" asks why a metric changed.

**Comment 2: nothing requires citations.** Tell Claude to cite where each answer came from, every time. Readers can then check the link and verify the claim.

**Comment 3: there is no fallback for low confidence.** Ask Claude to name the owning team or channel when it is unsure. The engineer then has someone to follow up with, which is more useful than a guess that needs checking.

**Comment 4: the reviewer cannot tell where to look first.** Append "flag anything you're not confident about," and begin your review of the draft at those flags.

**Comment 5: the answer format is unspecified.** Drop an example you like into the working folder, the folder you gave Claude access to, and Claude matches its structure and voice.

Revised prompt:

```text
Build an internal "ask anything" agent for engineers. When someone asks "how do I get a staging API key," "what owns the orders table," or "why did deploys slow down last month," find the answer across our systems, cite the source, and name the owning team or channel if you're not sure. Flag anything you're not confident about.
```